Spotify was making a big investment in prototyping, according to Niklas Gustavsson, its Chief Architect and VP of Engineering, in his Office Hours interview with Anthropic's Boris Cherny. The investment was aimed at engineers and at non-engineers alike. Gustavsson's reason was that Claude and similar tools let anyone take an idea, whatever it is, express it in natural language and have Claude implement it.